**The `skills/` folder of the `commercial-legal` plugin**

The `skills/` folder of the Commercial Counsel plugin (`commercial-legal`) in Anthropic's claude-for-legal repository holds eleven skills, each in a directory of its own. The renewal-tracker directory also carries a reference file, `references/renewal-register.yaml`.

```
skills/
├── cold-start-interview/
├── review/
├── review-proposals/
├── vendor-agreement-review/
├── nda-review/
├── saas-msa-review/
├── renewal-tracker/
│   └── references/renewal-register.yaml
├── escalation-flagger/
├── amendment-history/
├── matter-workspace/
└── stakeholder-summary/
```